Priya runs the machines that execute her company's Claude Code cloud sessions. A developer reports that Claude couldn't find the ticketing tools in its first reply but used them a message later. Priya considers scripting a restart.

She doesn't need one. Her setup is a self-hosted environment (public beta, Team and Enterprise plans), where a runner process on her infrastructure runs each session. The ticketing tools come from an MCP server, a Model Context Protocol server that supplies tools to Claude. A self-hosted session pauses briefly for MCP servers that are still connecting, and it does so at two separate points: at session startup and at the first turn. When a server misses a wait, its tools are absent as the first turn begins. They become available later without any action from Priya.